A data analyst named Tomás has an agent session and wants to attach something to it, then check what is attached. His notes show the same URL twice, and he wonders whether he copied one of them wrong.

He copied both correctly. In the Claude API beta, adding a session resource and listing session resources share one path, and the HTTP method decides which operation runs. A session resource is a GitHub repository, a file or a memory store.

```
POST /v1/sessions/{session_id}/resources   # Add Session Resource
GET  /v1/sessions/{session_id}/resources   # List Session Resources
```

Tomás replaces `{session_id}` with the ID of his session. He sends a POST to call Add Session Resource and a GET to the identical URL to call List Session Resources. Neither path contains a `{resource_id}` segment.